**Eight tools, one breakpoint**

Picture a support assistant that sends eight tool definitions with each Claude Messages API request. All eight can be stored in the prompt cache as a single prefix by marking only the eighth, because a breakpoint on a tool also takes in the tools listed before it. The marker to add is `"cache_control": {"type": "ephemeral"}`. Request one writes the cache, so the tokens of the eight definitions land in `cache_creation_input_tokens`. A request that follows before the entry expires reads it, and the same tokens show up under `cache_read_input_tokens`.